The Anthropic Go and Java SDKs each need two dependencies to work with Claude Models on Google Cloud (Google managed). Go fetches the SDK along with its `vertex` package:

```bash
go get github.com/anthropics/anthropic-sdk-go/v2
go get github.com/anthropics/anthropic-sdk-go/v2/vertex
```

Java adds `anthropic-java` and `anthropic-java-vertex`, both at version 3.27.0, with either Gradle or Maven. The Gradle form is:

```kotlin
implementation("com.anthropic:anthropic-java:3.27.0")
implementation("com.anthropic:anthropic-java-vertex:3.27.0")
```